**Keeping helper tools inside one Python program**

Priya maintains a small inventory app for a bike shop. She has a few Python lookups for Claude to call, and she would rather not launch and watch over a second program just to host them.

The Python Agent SDK (`claude-agent-sdk`) supports an in-process MCP server, meaning a server that provides tools from within her own application's process. She creates its configuration by calling `create_sdk_mcp_server()`. That configuration has the type `McpSdkServerConfig`, a `TypedDict` with three fields:

```python
class McpSdkServerConfig(TypedDict):
    type: Literal["sdk"]
    name: str
    instance: Any  # MCP Server instance
```

The `type` value is always `"sdk"`, `name` is a string that names the server, and `instance` holds the MCP Server object itself. No command or URL appears in this shape, unlike the stdio, SSE and HTTP configurations.